**Rotating an MCP tunnel token through the Claude Admin API**

An MCP tunnel has a token, and a connector presents that token's value when it connects. The Claude Admin API replaces the token through the Rotate Tunnel Token endpoint:

```
POST /v1/organizations/tunnels/{tunnel_id}/rotate_token
```

This endpoint is deprecated in favor of `/v1/tunnels` on the Claude API, so its behavior matters mainly to teams that maintain integrations already built on it.

One call does two things. It invalidates the tunnel's current token for new connections, and it returns a fresh value. The tunnel is selected by the only path parameter, `tunnel_id`, a string that holds the ID of the Tunnel.

The phrase "for new connections" sets the limit of the operation. Connections that were already established when the rotation happened are not severed. The change shows up when a connector is restarted: after rotation, a restarted connector must use the new value, because the old one is no longer valid for opening a connection. Rotation is therefore not a way to disconnect a connector that is currently connected.

A successful call returns a `BetaOrganizationTunnelToken` object. An example 200 response looks like this:

```json
{
  "id": "ttkn_bb97000eaec162831399ca9b6684a4fdf5be49ace5683057b017aab5c87e19e0",
  "tunnel_token": "eyJhIjoiRVhBTVBMRSIsInQiOiJFWEFNUExFIiwicyI6IkVYQU1QTEUifQ==",
  "type": "tunnel_token"
}
```

In this example the `id` begins with `ttkn_` and `type` is `"tunnel_token"`. The fresh token itself is the string in `tunnel_token`, which is the value that a connector needs the next time it starts.